`expiresInSeconds` in the Anthropic PHP SDK decides when a Claude Files API file expires, after which messages that reference the file fail. What the parameter does not offer is guaranteed deletion. A developer who intends to lean on expiry for data handling should first read the File expiration section of Anthropic's Files API documentation on platform.claude.com, since setting a number of seconds on `$client->files->upload()` is not a deletion control by itself.